**How often does a self-hosted Claude Managed Agents server check for queued work, and can I make that faster?**

On a server with `store.backend: postgres`, the answer is once a second by default. `scheduler.claim_poll_interval` (`CMA_SCHEDULER__CLAIM_POLL_INTERVAL`) sets how frequently a server that has a free turn slot looks in the database for work that is waiting. The default is `1s`.

You can shorten the interval as far as `50ms`, which is the minimum. The setting is for the Postgres store only, so it doesn't apply with `store.backend: memory`. It also concerns only servers with a slot free. The number of turns a server runs at once comes from `scheduler.max_concurrent_turns`.